**How an unflagged gap becomes a false statement to a customer**

Suppose a drafted reply tells a customer "your refund of USD 64.00 is being processed," while PayPal shows no transaction that matches. An owner who sends that draft has made a false claim. Preventing this outcome is the reason missing data has to be shown at the place in the message that it affects. The example and the reasoning appear under "Flagging data gaps inline, not at the end" in the gotchas reference file of ticket-deflector, one of the skills in Anthropic's small-business plugin.